`unshare: unshare failed: Operation not permitted` (`EPERM`) appears inside Anthropic Sandbox Runtime (srt) on Linux when a program tries to create its own user namespace. Affected are rootless podman and buildah, the namespace sandbox of Chromium and Electron, `unshare -r` in build scripts, and a nested `srt` or bubblewrap; commands of a root caller additionally cannot use `nsenter`, `ip netns exec` or `unshare -m`. Lifting the block means regarding `denyWrite` and the mandatory denies as ineffective against commands run that way. The setting that lifts it is `allowNestedUserNamespaces: true`.